An assistant at a photo studio searches the image archive through an MCP server and works with files in a container. Editing sessions outlast the archive's access token, so the developer restarts the conversation whenever the token refreshes.

No restart is needed with Claude API message threads (beta, header `message-threads-2026-08-12`), where a create request stores the conversation and continue requests add only new messages. The API does not store MCP server URLs, MCP authorization tokens or the container `id` with a thread.

Two things follow. First, `mcp_servers` and `container` must be included on each request that uses them, continue requests included, unlike `system` and `tools`, which are sent once. Second, the refreshed authorization token can simply go into the next request. The rest of `mcp_servers`, and the `skills` in `container`, remain fixed; altering them returns a 400 error with the code `thread_fingerprint_mismatch`.